Should you still verify a failed upload when the response seems to say not to retry? In Claude Platform's Plugins API, yes. After a `5xx`, you may resend Create a plugin as the test of whether the plugin exists, and you may compare versions after Create a version to see whether yours is among them. The warning you saw is aimed only at repeating the request without a check. That warning is the header value `x-should-retry: false`.